**Persona instructions at index 0 of `messages`**

*Our support bot's persona applies from turn one. Now that the Claude Messages API accepts `role: "system"` entries, do I just put it at the top of `messages`?*

Use the top-level `system` field for that persona. Mid-conversation system messages, which are `role: "system"` entries inside `messages` on select models, serve instructions that start applying partway through a conversation. One that carries content cannot be the first entry in the array.

```json
{
  "system": "You are the support assistant for a bike shop.",
  "messages": [
    {"role": "user", "content": "My chain keeps slipping."}
  ]
}
```

There is one exception to the first-position rule: a system message with empty content that only sets the effort level may come first.